**One request per game world is too much output**

A tabletop game studio has a Go service that asks Claude for an entire campaign setting in each batch request. Its trick for very long answers on Claude Sonnet 4.6 was the `output-300k-2026-03-24` beta header plus a large `MaxTokens` value. Now the studio wants Claude Sonnet 5.6 to write the settings.

Extended batch output isn't available on Claude Sonnet 5.6: that beta header doesn't raise the model's output limit. In batch requests, `max_tokens` has to stay at 128,000 or less (`MaxTokens` in Go and C#, `maxTokens` in Java and PHP). Longer output must be split across requests, so the studio can ask for geography, factions and adventures separately. A request left above the limit gets an `errored` result, even though the API still creates the batch.